**Refreshing Zoom Apps tokens**

The `refreshTokens` function in the Zoom plugin's Zoom Apps SDK OAuth reference renews access tokens, which expire in 1 hour. It posts `grant_type=refresh_token` and the refresh token to Zoom's token endpoint with a Basic header built from the client credentials.

```javascript
async function refreshTokens(refreshToken) {
  const response = await axios.post('https://zoom.us/oauth/token', null, {
    params: {
      grant_type: 'refresh_token',
      refresh_token: refreshToken
    },
    headers: {
      'Authorization': 'Basic ' + Buffer.from(
        `${process.env.ZOOM_APP_CLIENT_ID}:${process.env.ZOOM_APP_CLIENT_SECRET}`
      ).toString('base64')
    }
  });

  return response.data; // { access_token, refresh_token, expires_in }
}
```

Refresh tokens are single-use, and each refresh returns a new `refresh_token`.